**Do I need to register my own `ActivitySource` alongside the Anthropic SDK's source?**

*I wrap my Anthropic C# SDK calls in spans from `new ActivitySource("MyService")`. My OpenTelemetry tracer provider already adds `com.anthropic.sdk.csharp*`, so I assume that I'm finished?*

One step remains. The pattern `com.anthropic.sdk.csharp*` is for the SDK's spans, and your own source has a different name. Add `"MyService"` to the tracer provider with `AddSource`, next to the SDK's source:

```csharp
using var tracerProvider = Sdk.CreateTracerProviderBuilder()
    .AddSource("com.anthropic.sdk.csharp*")
    .AddSource("MyService")
    .AddConsoleExporter()
    .Build();

var source = new ActivitySource("MyService");
```

Use the same string in `AddSource` as in the `ActivitySource` constructor. Then make your SDK calls inside an activity started from `source`, so that your span contains the SDK span, which contains the Claude API span.